**Keeping Claude Code working after the laptop closes**

For Claude Code work to continue once your laptop is shut, the session has to run somewhere other than the laptop. A session that runs on cloud infrastructure does this, and Claude Code calls it a cloud session. Two kinds of infrastructure can host it: Anthropic-managed infrastructure, which is the default, or a self-hosted environment operated by your organization.